**Gaps in `agent.message` (Claude Managed Agents, beta)**

`agent.message` is the event through which a client reads the agent's text, but in a session with async tools some text might have no such event. The risk applies to text written in the same response that starts a script or a wait, and a reply to a user's message is no exception. While scripts are open, sending a message that asks for a report makes a report more likely, though it doesn't guarantee one.